A social media manager knows exactly which chore wastes her afternoons but has no idea how to phrase a technical request for software to fix it. She assumes she would need a specification first.

Austin Lau, a growth marketer at Anthropic, started his Figma plugin with a plain description. According to Anthropic's January 2026 article, he opened Claude Code and wrote:

"Claude, I'm working in Figma. I really want to be able to solve this challenge of this repetitive copy and pasting. Can you help me build a Figma plugin to help me solve my challenge?"

The prompt named the tool, the problem and the kind of help he wanted. In the article's account, Claude researched how best to build a plugin and what the limitations were, then started prototyping. After some troubleshooting, Lau had a working plugin installed in Figma.